**Where decrypted traffic goes under `network.tlsTerminate`**

`network.tlsTerminate` in Anthropic Sandbox Runtime (srt) hands each decrypted connection to an HTTP server that never listens. Every request on that connection passes through `filterRequest` and the credential hooks, then travels upstream over a separate TLS connection whose certificate is verified. The decrypted traffic and the credentials injected into it stay inside the SRT process and leave only re-encrypted, bound for that verified upstream. Another process has nothing to connect to, because srt opens no per-tunnel listener and no per-tunnel socket file.